"Does my network setup already fence in the agent's browsing?" asks a developer who runs a trivia-writing agent in three places: a locked-down cloud environment, an open one for experiments, and a sandbox on company hardware.

For Claude Managed Agents (beta), the answer depends on the environment type:

- **`limited` cloud environment:** `allowed_hosts` also limits `web_search` and `web_fetch`. With an empty list, neither tool returns a page or a search result.
- **`unrestricted` cloud environment:** the environment places no limit on the web tools.
- **Self-hosted sandbox:** also no limit. The web tools run on Anthropic's servers, so the company firewall does not limit them.

Only one of the three setups constrains browsing. Anthropic's guidance is to set `allowed_domains` on both tools in every type of environment. The field is spelled `allowedDomains` in Java and PHP, and `AllowedDomains` in C# and Go.